An order of magnitude can separate two readings of the phrase "12-month cap." The base might be total fees ever paid, fees under the current order form, fees over the last 12 months of usage, fees payable in the current 12-month period, or fees paid in the 12 months preceding the claim. For unclear wording, Claude is given this flag to use:

> "Cap base is ambiguous — `[the quoted language]` — could mean [X] or [Y]. Confirm before signing."

Both the flag and the rule to quote the exact contract language come from vendor-agreement-review, a commercial-legal skill in Anthropic's claude-for-legal repository.